**Where the binding rules for MCP icon metadata are found**

Anyone implementing icons or website links in the Model Context Protocol (MCP) should take the requirements from the current MCP specification and its changelog. The design as originally accepted survives separately, in a document that is not updated when the protocol later changes. That document is SEP-973, "Expose additional metadata for Implementations, Resources, Tools and Prompts," a Standards Track proposal that @jesselumarie created on 2025-07-15 and that has since reached Final status.